Node.js 20+ is the development runtime required to work on Canopy, a JIRA-like project management app, alongside pnpm or npm as the package manager and a modern browser such as Chrome, Firefox, Safari or Edge. These requirements make up the environment setup prerequisites in the Canopy build plan, a specification kept in the archived anthropics/riv2025-long-horizon-coding-agent-demo repository from the AWS re:Invent 2025 demo.